The prompt that saves a personal benchmark as a Claude skill should say what goes inside the skill. In the Claude Academy course "AI Fluency for Scientists" (beta), it ends with these instructions:

```
Put the five inputs and the passing criteria inside the skill, word for word, so that it runs without asking me anything. Then show me the skill.
```

The inputs are the material that Claude works on, and the passing criteria describe what a passing answer looks like for each item.